Keeping the Claude Code executable readable is the remedy for a failure that occurs in the middle of a running session. A user who hits it sees one of two messages in the terminal. One is `oh no: Bun has crashed`, and the other is `Bus error`; either one leads to that same step.